**My agent creates files with code execution and sometimes gets `pause_turn`. How do I make sure the files are still there when it continues?**

Look for a `container` field in the paused response. In the Claude Messages API, `pause_turn` signals that the server-side tool loop reached its iteration limit, and you continue by resending the response's `content` unchanged as an `assistant` message with the same `tools`. When that response includes a `container`, there is one more thing to send: the container's ID. Passing it back in the continuation request is what lets the turn keep its files. This is the container reuse mechanism of the code execution tool, so have your loop check for `container` each time it handles a pause.